**Q: "Invalid signature" on Zoom Android Meeting SDK. Which file in the Zoom plugin covers it?**

Use `signature-playbook.md`. The Zoom plugin, a Claude plugin for planning, building and debugging Zoom integrations that lives in Anthropic's `knowledge-work-plugins` GitHub repository, has an Android Meeting SDK reference at `skills/meeting-sdk/references/android.md`. That reference does not work through signature errors itself. It directs "Invalid signature" questions to `signature-playbook.md`. Its general troubleshooting advice sits alongside that pointer: collect logs and the specific error code, because many Android Meeting SDK issues are version or parameter mismatches.